**Questions and answers about MCP prompts**

**What is a prompt in the Model Context Protocol (MCP)?**
It is one of the three core primitives of an MCP server, alongside tools and resources. A prompt is a predefined workflow.

**Who decides when a prompt runs?**
The user does. Prompts are user-controlled, which means that a user action triggers them.

**Which actions can trigger one?**
Interactions with the UI. Examples include clicking a button, selecting an item from a menu and using a slash command.

**What kind of feature suits a prompt best?**
A workflow that people should be able to start on demand. If a team has a sequence of work it wants to define once and offer to users whenever they ask for it, an MCP prompt is the ideal fit.

**Is there an example in an Anthropic product?**
Yes. Claude's interface has workflow buttons below the chat input, and they are examples of prompts. Each button stands for a workflow that is predefined and optimized, and a user launches it with one click.

**How do those buttons compare with the rest of Claude's interface?**
Claude's official interface shows all three MCP primitives. The workflow buttons demonstrate prompts. The Google Drive integration shows resources, the primitive that brings data into an app. Tools, the functions that the model calls, are what Claude uses behind the scenes when it executes code or performs calculations.

**How can a developer tell that a planned feature should be a prompt?**
By looking at what sets it off. If the workflow is defined in advance and begins when a user chooses to run it through a button, a menu or a slash command, it fits the prompt primitive.